BambooHR has a listing in the Claude marketplace at claude.com/marketplace/plugins/bamboohr, with an "Add to Claude" button. The listing connects BambooHR to Claude for five kinds of work: looking up employee records, managing time off, running HR reports, tracking hiring, and keeping goals moving. Its one-line summary reads "Look up employees, check time off, run reports, and manage goals and hiring."